A request as broad as "things to do in Paris" can be turned into a set of options that suit a traveler's plans and budget by filtering on destination, dates, price range and categories. In Claude, these four ways of narrowing results are offered by the Viator app, which searches tours, attractions and experiences. The traveler starts by stating a destination and their interests, then refines what comes back.